A process server left papers at the front desk of a construction firm an hour ago. Helen, its general counsel, wants to know what to gather for the instruction to preserve records and how quickly it has to go.

To issue a legal hold, the `legal-hold` skill in the `litigation-legal` plugin of Anthropic's anthropics/claude-for-legal repository collects six inputs:

1. Scope: categories of documents, data and communications.
2. Custodians: named individuals likely to hold responsive material.
3. Date range: usually from the triggering event or earlier, through the present and ongoing.
4. Systems: email, Slack/Teams, file shares, devices (including BYOD, personal devices used for work, if applicable), Jira/Asana, CRM and legacy systems.
5. Urgency.
6. Effective date of the hold.

On timing, the skill says that if litigation has already been served, or a demand threatening suit has been received, the notice goes out today. Helen's firm has been served, so that rule applies.